**Q: I've reviewed ads for years but want to see how the Claude for Financial Advisors checklist handles related, extracted and predecessor track records. What does it ask for?**

Each type gets one check in the SEC compliance checklist that ships with Anthropic's plugin, reflecting the Marketing Rule as of July 2026. Related performance must include all related portfolios, unless the presentation meets the carve-out criteria. Extracted performance, meaning results pulled out of a larger portfolio, must come with the results of the total portfolio it was extracted from, or with an offer to provide them. Predecessor performance requires that the personnel and accounts be sufficiently similar and that disclosures be included.